`test-fixtures/corpus/threads/INC-2005.md` is a file in the On-Call Kit, Anthropic's GitHub repository anthropics/oncall-kit. It contains an incident thread written as a test fixture, and its heading says so outright: "INC-2005 — 2026-05-26 (FICTIONAL — test fixture)". The engineers who speak in it (Jordan Lee, Priya Shah and Dan Kovac), the dates it mentions and the numbers it reports are all made up. The thread does not record a real outage at Anthropic or at any other company.